**What the limited-sandbox migration removes, and what it leaves behind**

Claude Managed Agents (beta, header `managed-agents-2026-04-01`) can run an agent's code in a `limited` cloud sandbox. The Claude API rejects some calls made from such a sandbox, so developers follow a migration procedure: find the keys, work out who owns each one, move the affected calls elsewhere, delete keys, and check the result.

Ownership decides what happens to a key. There are three groups:

- The **session's organization** is the organization that runs the session.
- A **trusted organization** is another organization that an admin of the session's organization has added under **Trusted organizations for sandboxes** in the Claude Console. Its API keys and access tokens work in the sandbox as the session organization's own do.
- **Other organizations** are all the rest. A Claude Code routine token from a trusted organization is still treated as another organization's key.

The deletion step of the migration covers only the third group. Its final check confirms that no listed call is still made from the sandbox and that no other organization's API key remains. Keys from the session's organization and from trusted organizations survive the procedure untouched.

Those surviving keys have their own cleanup, done as a separate job. For the session organization's keys, first relocate whatever Claude API calls still depend on them, and then delete the keys. Keys from trusted organizations get the same two-part treatment: being on the trusted list lets a key work in the sandbox, but the key should still come out once its calls run somewhere else.

A team that has completed the migration has therefore finished one of two jobs. The second begins with the keys that the first one deliberately skipped.